**Q: Weird one: Claude is still using a plugin in our Slack channel even though we changed its installation settings last week. Bug?**

It's behavior to expect with Claude Tag. A plugin held by a Claude Tag Bundle can keep loading even when its installation settings make it `not_available` or limit it to a group of members. Those settings aren't a dependable way to stop a plugin in Slack.

To stop it, remove the plugin where it was added: from any list your pipeline sends, from every Bundle that holds it, and, in claude.ai, from other places such as all of Slack, a workspace, or a channel. A session that's already running might still keep it. The Claude Tag API for editing Bundles is in beta, for Claude Enterprise organizations only.